**Q: So League's AI engineering lead has only ever worked with Claude for agentic coding?**

No. Jordan Christensen, League's SVP of Data and AI Engineering, told Anthropic that he uses other agentic coding systems and platforms as well. What brings him back to Claude, he said, is trust: "With Claude, I know it's going to do the thing that I need done. As I give it harder problems, it keeps handling them."

Christensen also said the ceiling keeps moving. Every release he has picked up let him hand off something he was still doing by hand a month earlier. He did not tie these remarks to a particular model version. They describe his experience across releases at League, a healthcare software company.